For Claude to browse during a Claude Cowork task, one of two requirements has to be met. Either the Claude Desktop app is open and online, which the built-in browser depends on, or the extension is installed in the user's own Chrome, which is what Claude in Chrome depends on. Team and Enterprise organizations choose whether to allow both routes, a single one, or none.